A travel-planning app has a lead agent that passes questions about destinations to a helper agent. The developer wants the helper's definition to record what the helper is for and what kind of request suits it.

In Claude Managed Agents (beta), the `description` argument of `client.beta.agents.create` carries that information. A good worker description covers what the agent is, how to brief it and what comes back. This Python example defines a research worker for a multiagent session, where a coordinator delegates to other agents:

```python
worker = client.beta.agents.create(
    name="Web researcher",
    description="Fast, low-cost, read-only researcher. Give it one well-scoped question; it searches, reads, and reports findings with sources.",
    model="claude-haiku-5-5",
)
```

The first sentence characterizes the worker. The second asks for a single well-scoped question and says that findings arrive with sources. The worker's own instructions go separately in `system`.